**My plugin marketplace is in a GitHub repo. What do I tell people to type?**

Have them run this inside a Claude Code session, with your organization and repository names in place of the placeholders:

```
/plugin marketplace add your-org/your-marketplace
```

The short `owner/repo` form is enough for a marketplace on GitHub. A marketplace is the `marketplace.json` catalog that lists your plugins, and adding it lets users install those plugins.

Two prerequisites are worth putting in the same message. Each user needs `git` on their machine. If the repository is private, each user also has to be granted access to it.